**playbook-monitor agent**

playbook-monitor is an agent in the Commercial Counsel plugin of Anthropic's claude-for-legal repository. It is data-triggered, running after each pass of deal-debrief, the agent that checks signed agreements for playbook deviations. It watches the deviation log and proposes a playbook update when a clause has been overridden 5+ times in a rolling 12-month window. Users step through pending proposals with:

```
/commercial-legal:review-proposals
```